Three attempts, three 400 errors. Amara, who maintains software for a chain of garden centers, first put `claude-sonnet-5-5` in her create-agent request on Amazon Bedrock. She then tried `anthropic.claude-sonnet-5-5`, and finally pasted the full ARN of an inference profile.

Those are exactly the three forms of `model` that Amazon Bedrock refuses on the beta Create Agent endpoint of Claude Managed Agents (`POST /anthropic/v1/agents`). The first is a Claude model name, the second is an ID with no geography prefix, and the third is an inference profile ARN.

The accepted value is the inference profile ID, which begins with a prefix such as `us.`, `eu.` or `global.` that decides where the model runs. Amara can send it as a string or as `id` in an object:

```json
"model": "us.anthropic.claude-sonnet-5-5"
```